# Decision guide: telling Claude Security's four severities apart

Claude Security (beta, Enterprise plans) labels each vulnerability finding Critical, High, Medium, or Low. The label reflects how exploitable that individual finding is in your codebase, assessed with the project's threat model. The category of the vulnerability does not set the label, so one category can receive different severities in different repos. The questions below separate the levels.

**Can anyone exploit it over the network, with nothing standing in the way?** Critical requires all of the following: no login, no action by a victim, no special conditions, and an attacker who can both read and change data. Unauthenticated remote code execution in an internet-facing service is the typical case.

**Is the impact serious, with something that keeps it short of Critical?** That is High. Either the attacker needs a login or a victim's action, or the damage is partial, as when data can be read but not changed. A typical High finding is SQL injection behind a login that lets the attacker read and change data.

**Is the impact limited, with one realistic precondition?** That is Medium. A small amount of non-sensitive data is an example of limited impact, and a login is an example of the precondition. The typical finding is SQL injection behind a login that exposes only a few non-sensitive fields.

**Is the impact limited, and does the attack depend on conditions the attacker can't control?** That is Low. The attack needs a login or network proximity, plus special conditions outside the attacker's control. A timing side-channel requiring network proximity and thousands of requests is the typical case.